# Briefing for team leads: what Champion Kit will and won't do

**What it is.** Champion Kit (`champion-kit`) is a Claude Code plugin that supplies commands and routines to Claude Code champions. Claude prepares material from the champion's real repository, and the champion stays in charge of what gets used. Its base is the public Claude Code champion kit, to which it adds its own plays and steps of AI adoption. Those additions are not part of the Claude Code docs.

**Measurement.** `/champion-kit:maturity` scores an organization on the steps of AI adoption, backs the score with evidence and writes a polished, shareable HTML report. The plugin's README states that it never ranks people. The report covers teams, and when `/champion-kit:climb` helps one person pick a next step, that stays between the person and the champion.

**Footprint.** No hooks and no MCP servers are added. Some commands can read through tools already in place, such as `git`, the `gh` CLI or connectors, and are written to ask first. Exports land in a new temp folder outside the repository, and a command deletes the files it made when it is done.

**Messages.** The plugin's instructions say never to send a message to anyone, so notes and invites are drafts that the champion edits and sends. The office hours calendar event is the one exception. It uses only the champion's own calendar connector, needs approval of the exact event and includes only the people the champion names.

**File writes.** The instructions say to ask before writing a file such as a `CLAUDE.md` line, a skill or `ai-maturity-report.html`. In auto mode or accept-edits mode, Claude Code itself won't stop that write, so a prompt on every write requires Manual mode.